Three parameters, `limit`, `after_id` and `before_id`, page through the messages of a very long chat on the Claude Compliance API's Get chat messages endpoint (Claude Enterprise only). The response carries `has_more`, `first_id` and `last_id`. Paging is a choice: with `limit` omitted, the chat's full message set is returned in a single response. This request, made with a Compliance Access Key that has `read:compliance_user_data`, sets a limit:

```bash
curl --fail-with-body -sS -G \
  "https://api.anthropic.com/v1/compliance/apps/chats/claude_chat_01H5CWunD7RpVJ5bHa8RCkja/messages" \
  -H "x-api-key: $ANTHROPIC_COMPLIANCE_ACCESS_KEY" \
  -H "anthropic-version: 2026-10-21" \
  --data-urlencode "limit=100"
```